Lucia runs technology for a coworking space and has a Python function that works out which meeting rooms are free. She wants Claude to be able to call it through her MCP server and wonders how much extra wiring that takes.

In version 2 of the MCP Python SDK, a tool is a Python function with `@mcp.tool()` on the line above it, where `mcp` is the server object:

```python
mcp = MCPServer("rooms")

@mcp.tool(annotations=ToolAnnotations(read_only_hint=True))
async def find_available_rooms(
    day: date, hour: int, people: int = 1
) -> dict[str, Any]:
    """Find rooms that are available for one hour and seat enough people."""
```

The annotation marks the tool as one that only reads data, and the docstring describes what the tool does. Below the docstring, Lucia adds the body, which calls her booking API and returns the available rooms.